**Study notes: "get" versus "list" in Zoom Contact Center scopes**

Granular OAuth scopes are the scope strings that Zoom maps to individual API endpoints. The table kept in `granular-scopes.md`, part of the Zoom plugin in Anthropic's knowledge-work-plugins repository, shows that Contact Center resources handle listing in two ways.

*Pattern A: one read scope.* User templates are the compact case. Getting a template and listing templates both use `contact_center:read:user_templates:admin`. The remaining template scopes are `contact_center:write:user_templates:admin` to create, `contact_center:update:user_templates:admin` to update and `contact_center:delete:user_templates:admin` to delete. Teams follow the same pattern, with `contact_center:read:team:admin` serving every read, from getting a team to listing its supervisors.

*Pattern B: a separate list scope.* Everything under Variables works this way.

| Resource | Get one | List |
|---|---|---|
| Variable | `contact_center:read:variable:admin` | `contact_center:read:list_variables:admin` |
| Variable group | `contact_center:read:variable_group:admin` | `contact_center:read:list_variable_groups:admin` |
| Variable log | `contact_center:read:variable_log:admin` | `contact_center:read:list_variable_logs:admin` |

Note that the get scopes use a singular resource name and the list scopes use a plural one with a `list_` prefix.

*Changes under Variables.* A variable is created, updated and deleted with `contact_center:write:variable:admin`, `contact_center:update:variable:admin` and `contact_center:delete:variable:admin`. A variable group uses `contact_center:write:variable_group:admin`, `contact_center:update:variable_group:admin` and `contact_center:delete:variable_group:admin`. For variable logs, the only change listed is deletion, with `contact_center:delete:variable_log:admin`.